**Can I count plugin downloads from the Activity Feed? I'd like a complete tally for a dashboard.**

A complete tally isn't possible from that data. The Compliance API Activity Feed for Claude Enterprise has one download event, `claude_plugin_archive_accessed`, and it has two limits. It covers only the archives of member-owned plugins, and a record is not guaranteed even for those.

No other read through the Plugins API is recorded. Listing plugins, looking up a version, reading shares and downloading the files of an organization-owned plugin through the API all leave the feed unchanged. If what you want is how often members use plugins and skills, that usage reporting comes from the Analytics APIs.